**Our cost per acquisition jumped last month and the leads feel worse. I installed Facebook Ads Optimizer - Automations.app from the Claude marketplace, but I'm not sure which skill to start with. Any pointers?**

Start with `facebook-ads-account-audit`. According to the plugin's listing, this skill is meant for diagnosing three symptoms: rising CPA (cost per acquisition), lower ROAS (return on ad spend), and weaker lead quality. You have two of the three. It works on exports from Meta/Facebook Ads Manager and audits them for performance changes, funnel problems and priorities. So the input to prepare is your Ads Manager export.